The Claude for Legal connector guide, CONNECTORS.md in the anthropics/claude-for-legal repository, opens its list of what makes a good legal MCP (Model Context Protocol) connector with how the server is hosted. The connector should be a remote MCP server reached over HTTPS. Authentication can use OAuth or an API key, and the transport can be streamable HTTP or SSE (server-sent events).